**Remove in Claude Desktop 20.24353.0 and earlier versions**

**Remove** under **Import history** in Claude Desktop on third-party (3P) treats projects differently by version. In 20.24353.0 or later, it deletes a project's memory notes with the project, so notes that aren't in the new export file are lost, and it keeps a project in which the user started a session. In earlier versions, a session that the user started no longer belongs to a project. The deleted projects' memory notes then stay on the computer without showing in the app, and an administrator can restore them.